A principal investigator watching a tight budget lets a new technician explore a slide-prediction tool in Claude, but worries that browsing and experimenting will drain the lab's credits before any real work starts.

With the Strand AI connector for Claude, most exploration costs nothing. Reads, marker discovery, segmentation and dry-run estimates are all credit-free. The technician can look through samples, check which protein markers are available, request cell segmentation and do a dry run to see what a job would cost, without spending credits. The point where credits come into play is a real submission: submitting an inference job reserves the estimate that was displayed. A sensible routine for the lab is to have the technician get the dry-run estimate first and bring that figure to the investigator before making the real submission.